`auth_method` and `mfa_method` are two optional fields on the `social_login_succeeded` activity of the Claude Compliance API, which records a successful sign-in with Google, Apple or Microsoft. `auth_method` gives the method the user used to authenticate, and its value is `"social"`, `"unspecified"` or null. It may be absent on activities recorded before the field was introduced. `mfa_method` takes the value `"not_used"`, `"unspecified"` or null. The activity is returned by `GET /v1/compliance/activities`.